# How to list an organization's spend limits with the Claude API

The Claude API exposes an organization's spend limits through List Spend Limits, `GET /v1/organizations/spend_limits`. The endpoint is in beta.

**1. Check access.** If the organization is a Claude Console organization, listing its limits is in an early access preview. Contact your Anthropic account team to request access.

**2. Send the request with the beta header.** Requests must carry `spend-limit-reads-2026-09-26` in the `anthropic-beta` header:

```bash
curl https://api.anthropic.com/v1/organizations/spend_limits \
    -H 'anthropic-version: 2026-10-21' \
    -H 'anthropic-beta: spend-limit-reads-2026-09-26' \
    -H "Authorization: Bearer $ANTHROPIC_API_KEY"
```

**3. Read the response.** The body has two top-level fields: `data`, an array of spend limits, and `next_page`, which is a string or null. A Claude Console organization sees its newest limits first, and the list includes any read-only `usage_tier` limit.

**4. Choose a page size.** Without a `limit` query parameter, a page holds at most 20 limits. The parameter accepts values from 1 to 1000.

**5. Fetch the next page.** When `next_page` holds a string, pass it back in the `page` query parameter. The value is an opaque cursor, so copy it unchanged from the previous response rather than building or parsing it:

```bash
curl -G https://api.anthropic.com/v1/organizations/spend_limits \
    --data-urlencode 'limit=100' \
    --data-urlencode "page=$NEXT_PAGE" \
    -H 'anthropic-version: 2026-10-21' \
    -H 'anthropic-beta: spend-limit-reads-2026-09-26' \
    -H "Authorization: Bearer $ANTHROPIC_API_KEY"
```

Here `$NEXT_PAGE` is a shell variable holding the `next_page` string from the earlier call. Both `limit` and `page` are optional.